`next_step_guidance` is the Courtroom5 tool for users who are mid-litigation, that is, in the middle of a case. As the name indicates, it gives next-step guidance. Courtroom5 is a plugin in the Claude marketplace that offers civil legal guidance for self-represented litigants, and this tool sits beside two others, `case_intake_assessment` and `deadline_calculator`.